**Status report: MCP Inspector V2 work items as of the charter adopted on 2026-04-11**

When the Inspector V2 Working Group (WG) of the Model Context Protocol (MCP) community adopted its charter on 2026-04-11, it listed six active work items for Inspector V2, the redesigned MCP inspector. They fell under three statuses.

**In Progress.** Three items were under way. Cliff Hall and Ola Hungerford owned the Web Inspector UI, described as Mantine and TypeScript "dumb" components with real MCP/Core interfaces. Bob Dickinson owned the other two: the Inspector Core shared-code architecture, which the front-ends build on, and the CLI Inspector (command line) together with the TUI Inspector (terminal UI).

**Planning.** Two items had this status, and the WG Leads owned both. One was the migration of the existing Inspector on the `main` branch to a `v1.x` maintenance branch, which goes together with deprecating that existing Inspector. The other was the testing apparatus, made up of shared test harnesses, fixtures and integration tests across Core, Web, CLI and TUI.

**Blocked.** One item was waiting on another group. Adoption of MCP TypeScript SDK V2 inside Inspector Core, owned by Bob Dickinson, was gated by the TypeScript SDK WG. The group's scope covers this adoption once SDK V2 is available.

These statuses describe what the charter recorded on its adoption date. They do not show whether an item has since been completed.